**Q: I've been building on MCP for a while, and the flaw I'm looking at seems to be in the protocol spec itself, not in Claude.ai's integration. I assume the anthropics/claude-ai-mcp security policy still covers it, since the repo is all about MCP?**

It doesn't. The security policy (SECURITY.md) of anthropics/claude-ai-mcp lists issues with the MCP (Model Context Protocol) specification as out of scope. It directs them to the modelcontextprotocol/specification repository at https://github.com/modelcontextprotocol/specification. The anthropics/claude-ai-mcp repository is about how MCP is integrated into Claude.ai, and its README draws the same line, listing the specification among the things it does not cover and linking to that same specification repository.